At a veterinary clinic network, scheduling agents run on a Google Kubernetes Engine (GKE) cluster at version 1.35. The developer wants to choose when the agents' isolated pods change over to the newer API, without GKE upgrading the cluster first.

Any GKE cluster earlier than 1.36.3-gke.1767000 serves the `v1alpha1` API of the Agent Sandbox add-on, which self-hosted Claude Managed Agents uses for its sandbox pods. GKE's automatic upgrades replace that API with `v1beta1`. The order is therefore fixed: hold automatic upgrades first, then move the sandboxes to `v1beta1`.

The hold is a GKE maintenance exclusion, and its type depends on the version. On 1.35, as at this clinic, configure `no_minor_upgrades`. A 1.36 patch before 1.36.3-gke.1767000 needs `no_upgrades`, whose length GKE limits. In both cases, finish the move before the exclusion ends.